# Questions and answers: access fields on `claude_artifact_sharing_updated`

These answers cover the sharing activity returned by the Compliance API at GET `/v1/compliance/activities`.

**Can an artifact be publicly editable according to these fields?**
The write axis has no `public` value. `previous_write_mode` and `new_write_mode` are `owner`, `users` or `org`. Only the read axis, in `previous_mode` and `new_mode`, adds `public`, meaning anyone on the internet.

**How do Claude agents show up?**
Agents are listed by `cagt_…` identifier when their channel holds access. `read_agent_ids` covers view access and `write_agent_ids` covers edit access after the change, while `previous_read_agent_ids` and `previous_write_agent_ids` give the earlier state. Each list is empty when no agent qualifies.

**An agent id appears on an update. Was it just granted access?**
Not necessarily. The after-change agent lists show standing grants, so an artifact shared with agents carries them on every sharing update. A difference from the `previous_` list is what reveals a change.

**Do groups behave the same way?**
Yes. Admin-managed groups (`rbac_group_…`) appear in `read_group_ids` and `write_group_ids` as standing grants, with `previous_read_group_ids` and `previous_write_group_ids` for the prior state. A group with edit access is also listed as a read group, since editing implies viewing.

**Does an empty `audience` array mean only the owner has access?**
No. `audience` is the artifact's own sharing audience after the change. When it is empty, the artifact isn't itself shared with named users, its organization or anyone with the link, but access can still come from elsewhere, for example the folder holding it or a folder above that one.